A maintainer of an open-source library tried the newer model on a few tidy, clearly specified bug fixes and saw no drop in the number of steps. He asks whether he is missing something.

Addy, writing in "The cost of a task on Opus 5.5", describes exactly this outcome when comparing Claude Opus 5.5 with Opus 5: "On a well-scoped task, both models finish in about the same number of turns, and the price cut is all you get. The gap should be biggest on open-ended tasks, where a model can spend many turns on the wrong idea. No single number holds for every codebase, so measure it." The maintainer's well-scoped fixes still get the lower price. To see whether Opus 5.5 also saves turns, he can follow Addy's advice and measure it on open-ended work in his own codebase.